**Does Anthropic say anything about how it uses AI internally, or is its enterprise guide only about other companies?**

It covers Anthropic's own practice too. The foreword of Anthropic's Enterprise AI Transformation Guide says that the guide shares how teams at Anthropic deploy AI across functions, and it describes a range running from engineering and legal teams to marketing and HR. The internal examples therefore aren't limited to technical work. This material comes in addition to the guide's main subject, a three-step approach (lay the foundation, launch a pilot, scale impact) that Anthropic says it developed working alongside companies like Cox Automotive, Thomson Reuters and NBIM.